A sales representative gets a message from IT saying the company's managed assistant is ready for her iPad. She opens the App Store, sees she could search for several things, and is unsure what to install or which login to use.

The app she needs is Claude for Intune, and it appears under the name "Claude Intune." Once her IT team has finished setup, she downloads it from the App Store or from her Company Portal. She then signs in with Microsoft and her company's SSO (single sign-on). The order matters: the download and sign-in come after IT's setup is complete. Claude for Intune is a separate Claude app for iPhone and iPad, announced by Anthropic on October 5, 2026.